**Are there typed helpers in Anthropic's Python SDK for citable search hits, or do I hand-roll dicts?**

The Python SDK has types for this in `anthropic.types`. `SearchResultBlockParam` builds a `search_result` block (your own content, which Claude can cite), and `TextBlockParam` builds each text item inside its `content`. When the hits come from a tool, `ToolResultBlockParam` wraps them, and `MessageParam` types your conversation list.

```python
from anthropic.types import (
    MessageParam,
    TextBlockParam,
    SearchResultBlockParam,
    ToolResultBlockParam,
)

hit = SearchResultBlockParam(
    type="search_result",
    source="https://docs.company.com/quickstart",
    title="Getting Started Guide",
    content=[
        TextBlockParam(type="text", text="Generate an API key from the dashboard.")
    ],
    citations={"enabled": True},
)
```

Keep the `citations={"enabled": True}` argument, because citations are disabled by default.